`identityProvider` in the Anthropic PHP SDK, like its counterparts in other languages, supplies an Azure workload's Microsoft Entra token so that the SDK can run the `POST /v1/oauth/token` exchange and keep the access token refreshed. Where the option takes a token provider, each refresh invokes that provider again. The counterparts are:

- Python: `identity_token_provider`
- TypeScript: `identityTokenProvider`
- C#: `IdentityTokenProvider`
- Go: `option.WithFederationTokenProvider()`
- Java: `IdentityTokenConfig`
- Rust: `.identity_token()`